**Design note: scheduling certificate renewal for an MCP tunnel**

*Context.* We run an MCP tunnel for Claude Platform (research preview) on Docker Compose with programmatic access, so the stack includes the `setup` service. The MCP proxy serves a TLS server certificate, and as the operator we must monitor its expiry and renew it before it lapses.

*Decision.* Run this command on a fixed schedule, from inside the `mcp-tunnel/` deployment directory, where upgrade commands belong:

```bash
docker compose run --rm setup renew-cert --output=dir:/data --renew-before=720h
```

*Why repeated runs are safe.* With `--renew-before=720h`, the command does nothing as long as the certificate has more than 30 days left. The schedule can therefore fire regularly without replacing a certificate that still has plenty of validity.

*Why this doesn't repeat installation.* The `setup` service's `command` in `docker-compose.yaml` contains the `init` arguments. Arguments typed after the service name override that `command` while leaving the `entrypoint` in place. The basic form, `docker compose run --rm setup renew-cert --output=dir:/data`, thus runs `/setup renew-cert --output=dir:/data` in the container, and our scheduled form adds the one extra flag.

*Why the job has no restart step.* The proxy config points at the certificate:

```yaml
tls:
  cert_file: /data/tls.crt
  key_file: /data/tls.key
```

The proxy polls `tls.cert_file` and picks up a renewed certificate by itself. That automatic reload also applies to deployments without programmatic access, where the certificate is re-signed by hand.